Passing `flush=True` to `print()` is a standing best practice for Claude API streaming in Python: always flush, so that tokens are displayed right away. The usual line is `print(text, end="", flush=True)`, run once for each fragment from `stream.text_stream`, the text iterator of the Python SDK's streaming helper. The same argument belongs in async code, as below.

```python
async with async_client.messages.stream(
    model="claude-opus-5-6",
    max_tokens=64000,
    messages=[{"role": "user", "content": "Write a short fable"}]
) as stream:
    async for text in stream.text_stream:
        print(text, end="", flush=True)
```